`unauthorized_client` from `https://auth.claude.com/v1/oauth/token` usually points at your app's setup for Linked billing, the Claude Platform beta that bills Claude API requests to a customer's organization. When the code exchange returns it, check three things: whether the app has an operator service account, whether it has a default workspace, and whether that workspace has been archived.